The "Native Meeting SDK Multi-Platform Delivery" flow in the partner-built Zoom plugin for Claude lists three situations in which it applies. The first is shipping a shared meeting feature set across multiple native clients. The second is needing consistent auth/signature and role policy across platforms. The third is needing version-drift guardrails, together with staged rollout checks for each platform.